Rosa handles deployments for an online shop. She wants to choose which model her release shortcut in Claude Code uses, and she wants it to run only when a person starts it.

Both settings live in the slash command's frontmatter, the YAML block between `---` lines at the top of its Markdown file. According to the plugin-dev command-development skill, the `model` field specifies the model, with example values `sonnet`, `opus` or `haiku`. Setting `disable-model-invocation` to `true` makes the command manual-only:

```markdown
---
description: Deploy to environment
model: sonnet
disable-model-invocation: true
---
```

With these two lines, Rosa's command names `sonnet` as its model and is manual-only. She could put `opus` or `haiku` in the `model` field instead.